**What goes in `params` when reading an MCP resource**

A URI alone is not enough for a `resources/read` call under the Model Context Protocol (MCP) 2026-07-28 schema. The client must send the `uri` string together with `_meta`, a `RequestMetaObject`, because both are required. It may add an `InputResponses` value under `inputResponses` and a string under `requestState`, and it may equally omit them. The type that sets out these four fields is `ReadResourceRequestParams`.